Supplying an output schema to a batch request, a beta message creation or a beta token count works one way on `anthropic` Python SDK 1.x: the JSON schema dict goes in `output_config` under `"format"`. The older `output_format` name was removed from batch params, from `beta.messages.create()` and from `beta.messages.count_tokens()`, the last of which had accepted only dicts in 0.x. A Pydantic model can still produce the dict through `model_json_schema()`.

```python
client.beta.messages.create(
    ...,
    output_config={"format": {"type": "json_schema", "schema": Shipment.model_json_schema()}},
)
```